A distributor's integration engineer syncs customers from the billing system into Salesforce every night. She knows each customer's billing number but not the Salesforce record ID, and she can't tell in advance who already exists. The Salesforce REST API addresses records by external ID, meaning a value stored in a chosen field. The salesforce-api skill in Anthropic's claude-tag-plugins repository lists the path:

```
GET / PATCH / DELETE /sobjects/{type}/{extField}/{extValue}
```

`GET` reads, `DELETE` deletes, and `PATCH` upserts, which means it creates or updates. The PATCH response is `201` when a record was created and `200` when one was updated, and the body includes `"created"`. If the external ID isn't unique, Salesforce answers `300` along with the matching records, so her script must handle that case. On nights when she only wants to refresh existing customers, adding `?updateOnly=true` ensures that the call never creates a record.